A language-tutoring app adds up its Claude consumption by logging every call to its own database. The finance lead wants figures for the whole organization, and the developer finds two similarly named options on Claude Platform.

For tracking an organization's usage and costs, the one to pick is the Usage and Cost Analytics API, which is in beta. Its endpoints are `/v1/organizations/analytics/usage` and `/v1/organizations/analytics/cost`, covering the two kinds of figure that the finance lead wants.

The other option, the Usage and Cost API without "Analytics" in its name, is the legacy API for this data. Its usage endpoint is `/v1/organizations/usage_report/messages`, so that path identifies code written against the older API.

If the tutoring company were a Claude Enterprise (claude.ai) organization, it would call the Usage and Cost Analytics API with a key that has the `read:analytics` scope.